**Checking whether the golden chunk was retrieved**

To evaluate a retrieval pipeline that supplies documents to Claude, one can pair each test query with a "golden" chunk or document and then ask a yes-or-no question: did it show up among the first k items that the pipeline returned? With k set to 10, only the first 10 retrieved documents count. The metric built on this check is Pass@k, where k stands for the number of top results examined.